Picking a screenshot size is only one way to adjust an agent that operates a computer. Once the resolution is chosen, the model's behavior can be tuned further by changing how it balances capability against speed and token cost. On Claude Opus 4.8 that control is the effort parameter, and experimenting with effort settings can help a computer use workload as part of the testing you do for your own use case.